# Questions about the event stream when a workflow run is open

These answers cover Claude Managed Agents (beta on the Claude API, Claude Platform on AWS, and Claude Models on Google Cloud (Anthropic managed)). A workflow run executes an agent-written program whose agents work in their own session threads.

**Where do tool calls from a run's threads appear?**
They come through the primary stream, as do requests for tool confirmation. The `session_thread_id` field identifies the thread that asked. Put the event's `id` in `custom_tool_use_id` for a custom tool result, or in `tool_use_id` for a confirmation.

**Should my client wait for `session.status_idle` before replying?**
No, it should respond when the event arrives. Other threads in the run can keep the session `running` while one thread waits on you.

**Can several tool results share one request?**
Send them separately. One refused event causes the server to refuse everything in that request.

**Will reconnecting deliver the events I missed?**
A new connection carries only what is emitted after it opens. To fill the gap, list the session's events with a `types` filter (`types[]` in curl, `Types` in C# and Go) holding one entry per event type. Feed each `next_page` back as `page` until it is `null` or missing.

**Is there a call that returns all runs?**
No endpoint lists them. State comes from `workflow_run.created`, `workflow_run.status_running`, `workflow_run.status_idle`, and `workflow_run.status_ended`. Progress comes from `workflow_run.phase_started` and `workflow_run.phase_ended`.

**How far can the rebuilt state be trusted?**
After an interrupt, a paused run might still appear to be running. When a run has no status event so far, it has not begun running.